**Q: Our team has its own commit message style and a sign-off step. I figured those belong in CLAUDE.md too, not only the architecture notes. Am I on the right track?**

That is correct. Anthropic's guide to CLAUDE.md files (November 25, 2025) recommends documenting testing requirements, commit message format and any approval steps in CLAUDE.md, the configuration file that Claude Code incorporates into every conversation. A commit style and a sign-off step match two of those three items directly, so the remaining thing to add is what the team requires in the way of tests.

The guide's stated reason is that when Claude knows the workflow upfront, it structures its work to match the team's actual process rather than guessing at it.